`/firecrawl:agent` is the command that runs the AI agent included in the Firecrawl plugin for Claude Code. The agent is meant for autonomous multi-source data gathering. A user describes the needed data in plain language, and the agent finds it, navigates to it and extracts it across multiple websites. No URLs are required.

```
/firecrawl:agent
```